Resizing a knitting pattern takes careful stitch arithmetic, so the maker of a pattern converter worries that his C# request contains no instruction to reason first. He has started pasting "please think carefully" into every prompt.

His model is Claude Opus 5.6, where thinking is always on. The same holds for Claude Sonnet 5.6 and Claude Opus 5.5. With the Anthropic C# SDK, omitting the `Thinking` property and sending `ThinkingConfigAdaptive` (the mode in which Claude decides when and how much to think) are equivalent on these models, so this request already gets thinking:

```csharp
var response = await client.Messages.Create(new MessageCreateParams
{
    Model = "claude-opus-5-6",
    MaxTokens = 16000,
    Messages = [new UserMessageParam { Content = "Resize this 96-stitch hat for 112 stitches." }],
});
```

Depth is set with `OutputConfig.Effort`, default `medium` on these three models. `ThinkingConfigDisabled` or a thinking budget returns a 400.